In a device trial, the clinical-trial-protocol skill from Anthropic's anthropics/healthcare repository asks Claude for device specifications and settings, procedure details like surgical technique or implantation approach, and reasons for procedure timing or frequency. In a drug trial it asks how the dose was reached: Phase 1 maximum tolerated dose or recommended Phase 2 dose (MTD/RP2D), Phase 2 dose-finding, pharmacokinetic/pharmacodynamic (PK/PD) modeling, animal studies with human equivalent dose (HED) calculation, and earlier clinical safety and efficacy signals, plus route, frequency and specific citations. Either version fills subsection 4.3, Justification for Dose.